A telescope-instrument group reports one speed metric for its Claude Opus 5.5 calculation agent: seconds per job, averaged. The group is about to test a "time matters" sentence plus an elapsed-time clock, a stamp like `[elapsed 252s]` added to the newest `user` message before each request.

That metric can flatter the change. On Anthropic's internal set of 70 research-level physics problems, the single Claude Opus 5.5 agent's average time fell 14%, but the typical problem, the median of per-problem ratios, ran only 7% faster. The whole average saving came from one problem, where the agent without the sentence and clock ran code for about half an hour per attempt. Excluding it, average time was about the same either way, and the score was 3.0 points lower with the changes. The group should track the median ratio and inspect its longest jobs.